**Q: I signed out of Claude Code in VS Code with no Claude view open and got an error. I'm signed out anyway, right?**

Don't assume so. Version 2.1.335 of the Claude Code VS Code extension (December 3, 2026) changed sign-out: when no Claude view is open, a failed sign-out shows an error, and you may stay signed in. Treat the error as a sign that your sign-in could still be active.

The release made a second change for setups that run Claude Code behind a process wrapper, meaning another program that launches it. In that case the notice says where the sign-out ran, so read it to see which place the sign-out applied to.